**Where do I change conversation retention, and which option matters for local sessions?**

*I'm the new admin. Someone set a period for artifacts, but the Compliance API results look unchanged.*

The custom conversation retention period is set in claude.ai, on the **Data and privacy** page under **Organization settings** (`https://claude.ai/admin-settings/data-privacy-controls`).

Unchanged results are correct. Periods set for artifacts or for projects have no effect on local sessions, which are the Claude Enterprise sessions that run on users' machines. Only a finite period set for chats or for all data applies to them, and it replaces the 6-year default in either direction. In organizations with HIPAA readiness enabled, content is kept for 30 days from capture, and the custom period takes over only when it is shorter.